Either form of an enum argument, the case or its value, remains valid input after upgrading the Claude API PHP SDK to v1 for API version `2026-10-21`. What comes back out has changed. Before v1, a case you handed in was kept as a case. From v1 the object keeps the value behind the case, which is the type its property was declared with all along. This applies to `with()` and to setters like `withAllowedCallers()`.

```php
// Both calls are accepted, and in v1 both leave the value in allowedCallers.
$a = CodeExecutionTool20250825::with(allowedCallers: [AllowedCaller::DIRECT]);
$b = CodeExecutionTool20250825::with(allowedCallers: [AllowedCaller::DIRECT->value]);
```